Porting a Claude Academy enrollments sync (Admin API, Claude Enterprise organizations without HIPAA readiness enabled) from Python to another Anthropic SDK language means respelling three fields.

- The value behind incremental reads, `updated_at`, becomes `updatedAt()` in Java, `updatedAt` in PHP, and `UpdatedAt` in Go and C#.
- Whether and when a badge was issued, `badge_issued_at`, becomes `badgeIssuedAt()` in Java, `badgeIssuedAt` in PHP, and `BadgeIssuedAt` in Go and C#.
- The stable identifier, `id`, becomes `id()` in Java and `ID` in Go and C#.